The finance lead at a debate-prep startup compares the screen with the invoice. Students see a few sentences of Claude's reasoning, yet the output token counts are far higher than those sentences and the answer would explain.

The app sets `display` to `"summarized"`, so the `thinking` field of each thinking block holds a summary and not the raw thinking. On the Claude API, output tokens count the full thinking, not the summary, so the visible text is the wrong thing to measure. Cost tracking should use the token counts in `usage`.

The summary keeps the key ideas of the reasoning. A different model writes it, and the model that did the thinking never receives it. On later requests, the API restores the reasoning from the block's `signature`, which holds the full thinking, encrypted.